**Are revenue and EBITDA in the `/comps` template labeled as fiscal-year numbers?**

No, the template labels them LTM (last twelve months). In the output format reference for the `/comps` command in anthropics/financial-services, the columns read Revenue (LTM) and EBITDA (LTM), while Growth is marked YoY, meaning year over year. The header above those columns gives the sector, the companies compared, an as-of date and the units, which are USD millions:

```
[SECTOR] - COMPARABLE COMPANY ANALYSIS
[Company 1] • [Company 2] • [Company 3] • [Company 4]
As of [Date] | All figures in USD Millions
```

The command's quality checklist separately accepts either all LTM or all FY (fiscal year), provided the periods are consistent.